**Q: The auto mode notice in Claude Code tells me bash was blocked, but not which command. Where do I see what Claude was trying to run?**

The command or URL behind a denial from auto mode's classifier is available in three places:

- **The Recently blocked tab.** In the terminal, run `/permissions`, select **Recently blocked**, and highlight the action's row.
- **A hook.** A `PermissionDenied` hook receives the exact input as `tool_input`, which suits capturing denials programmatically.
- **The conversation.** Find the tool call itself. If it appears shortened or folded into a summary line, press `Ctrl+O` to open the transcript viewer.